The HR sample tasks on Anthropic's Claude product overview page are three, each displayed on "Opus High." Claude checks a job description against a leveling guide, returns an edited version and adds an interview kit. It turns an engagement survey export into an executive readout, using a skill named People readout so that the format matches the previous survey wave. It also runs a merit analysis of compensation data against the budget and then drafts compensation letters from a template.